**Checking a Claude span attribute instead of guessing**

*I've been inferring span attributes from whatever shows up in our Claude traces. Is there an authoritative list?*

Use the span reference for Claude Platform's OpenTelemetry tracing: `https://platform.claude.com/docs/en/api/opentelemetry/spans.md`. It is the lookup for four things about a span: its name, its parents, its children and its attributes. Find the span you care about and read its attributes there. The page is filed under `api/opentelemetry`, apart from the OpenTelemetry overview and setup pages under `manage-claude`. Because Claude Platform docs URLs ending in `.md` return Markdown, it can be fetched directly:

```bash
curl https://platform.claude.com/docs/en/api/opentelemetry/spans.md
```